**I assumed `artifactsEnabled` was the master switch for every kind of artifact in Claude Desktop on 3P. If it's off, live artifacts are off too, right?**

No. In Claude Desktop on third-party (3P), `artifactsEnabled` controls only Design and Slides artifacts, meaning designs and slide decks. Live artifacts, the interactive pages that Claude saves on the device, have their own keys, such as `liveArtifactsEnabled`. Those keys apply whatever the value of `artifactsEnabled`, and they apply in Code sessions too.

The key does reach into Code for designs and decks. In Claude Desktop 20.3155.0 or later, `artifactsEnabled`, `artifactsDesignEnabled` and `artifactsSlidesEnabled` also decide whether users have Design and Slides in Code sessions.